**I have a half-finished multi-image Instagram post and the slides don't flow. Am I right that the Instagram Posts Skills plugin from Automations.app can rework a draft like that as well as start a new one?**

That's right. In the Instagram Posts Skills - Automations.app plugin, the `instagram-carousel-storyboard` skill is described as able to plan or revise an Instagram static-image carousel, which is a post made of several image slides. The listing says it addresses the sequence, slide-by-slide copy, the visual system, continuity, the payoff and a clear next step. Sequence and continuity are the elements closest to your flow problem. The stated scope is carousels built from static images.